**Q: Our engineers each run several Claude Code sessions at once, and fast mode left on is getting expensive. Can I rein that in centrally without visiting every laptop?**

Yes, if you're an Owner on a Team or Enterprise plan. Owners can deploy `fastModePerSessionOptIn` across the whole organization through server-managed settings:

```json
{
  "fastModePerSessionOptIn": true
}
```

Every session then starts with fast mode off, and users enable it with `/fast` per session. Since fast mode costs more per token, this helps control spending where people run multiple concurrent sessions.

One effect to plan for: once managed settings set this key, `/fast on` works only in an interactive terminal session. Non-interactive mode, the VS Code extension, and cloud sessions refuse it, reporting that the organization has disabled fast mode.